**`sandbox_egress_restricted` on List Tunnel Certificates**

`sandbox_egress_restricted` is an error code that List Tunnel Certificates (`GET /v1/organizations/tunnels/{tunnel_id}/certificates`) can return. It comes with HTTP status 403 and appears in the response body as the value of `error.details.error_code`. Like any method, this deprecated Admin API beta endpoint can also return the general HTTP errors. Its successor for MCP tunnels is `/v1/tunnels` on the Claude API.